**Q: I've been branching on HTTP status alone when a call to add a Workspace member fails in the Claude API. Is there something more precise in the response?**

There is. For the Create Workspace Member endpoint (`POST /v1/organizations/workspaces/{workspace_id}/members`), each endpoint-specific error code is the value of `error.details.error_code` in the response body. Two codes are listed:

- `workspace_member_limit_exceeded` (HTTP status 400): the Workspace has reached the member limit that Anthropic set for it.
- `sandbox_egress_restricted` (HTTP status 403).

Those two are not the only possible failures. Like any method of the Claude API, this endpoint can also return the general HTTP errors, so keep a fallback branch for responses that match neither code.